Suppose a participant in a randomized trial is assigned to the treatment arm but ends up receiving the control by mistake. The study coordinator asks which arm that person belongs to when the team measures whether the treatment worked.

Under the Intent-to-Treat (ITT) definition in the clinical-trial-protocol skill, part of Anthropic's anthropics/healthcare repository, the participant stays in the treatment arm. The skill's Step 4 file, `04-protocol-operations.md`, defines ITT as all randomized participants, analyzed according to treatment assignment as randomized, regardless of the treatment actually received. Everyone who undergoes randomization is included, and there are no exclusions.

ITT is the skill's primary population for efficacy analyses. The stated reason is that it is a conservative approach that preserves randomization. When Claude drafts Section 9.3 of a protocol with this skill, the definition, inclusions, exclusions and use are each written out.